**Why a federated Anthropic token may be shorter-lived than configured**

An access token minted through an Anthropic federation rule (the rule binding an external OIDC identity to Anthropic) can receive less time than the rule specifies. The cap takes the smaller of the configured lifetime and twice the remaining assertion validity, then raises the result to 60 seconds if it is lower: `max(60, min(this value, 2 × remaining assertion validity))`. With 20 seconds of validity left, for example, the cap works out to 60 seconds. The configured lifetime is the rule's `token_lifetime_seconds` attribute.